Orders and payments happen outside Claude Commerce Agents: no code in Anthropic's anthropics/commerce-agents repository places an order or takes payment. A business therefore chooses how the rendered cart is handed off. A marketplace with separate seller checkouts shows one link per seller, and a platform whose cart API cannot take payment server-side opens its hosted checkout URL; both are supplied by implementing `checkout_handoff`. An in-app checkout route needs no implementation, since linking to it is the default. The card itself is produced by the `checkout` tool, the agent's last step.